A bootcamp student named Keisha expects Claude Code to leave her occasional heads-up notes while she builds a practice app. A whole afternoon passes without one, and she cannot tell whether there was nothing to flag or whether the thing isn't running.

Those notes come from the You should know mod in Claude Code, and a debug switch shows whether it is active. In Claude Code v2.1.287 or later, setting the environment variable `CLAUDE_CODE_YOU_SHOULD_KNOW_DEBUG` to `1` displays, above the prompt, a line for each of the last three checks the mod made in this session. Keisha uses Windows PowerShell, so she runs:

```powershell
$env:CLAUDE_CODE_YOU_SHOULD_KNOW_DEBUG = "1"
claude
```

If lines show up above her prompt, the mod is checking even though no notes have appeared. Set this way, the variable lasts only for that terminal session.